**When your own skill doesn't load and a bundled one runs instead**

A skill or custom command you wrote can be absent from a Claude Code session purely because of its name. If you type the command and get the version that Claude Code includes, the bundled `/ship` or `/steward`, rather than your own instructions, check what you called your skill folder or command file. In sessions where `/ship` is available, Claude Code doesn't load a skill or command of yours named `ship`, `ship-local`, or `steward`.